**`workspaceID:` in the Claude API PHP SDK**

`workspaceID:` is a named argument of `create()` in the Claude API PHP SDK that names the workspace for that call. It is meant for an API key that isn't scoped to one workspace, and it has to be repeated on each `create()` call. The alternative works at the client level: a middleware, a function that can modify each outgoing request, sets the `anthropic-workspace-id` header for the whole client.

```php
$message = $client->messages->create(
    model: 'claude-opus-5-6',
    maxTokens: 1024,
    messages: [['role' => 'user', 'content' => 'Hello']],
    workspaceID: 'wrkspc_...',
);
```